Subsession support in the Zoom Video SDK for Linux is spread over six classes, according to the API reference in the partner-built Zoom plugin for Claude. A subsession participant is `IZoomVideoSDKSubSessionParticipant`, a subsession user is `ISubSessionUser`, and the subsession kit is `ISubSessionKit`. Help requests have a handler named `ISubSessionUserHelpRequestHandler`. The last two, grouped with the SDK's other helpers, are the manager `IZoomVideoSDKSubSessionManager` and the helper `IZoomVideoSDKSubSessionHelper`.